The memory tool (`memory_20250818`) lets an agent built on Claude Sonnet 4.6 improve at specific tasks over time, and its typical use spans at least two sessions. In session 1, Claude solves a problem and writes down the pattern it found. In session 2, Claude applies that learned pattern immediately, which makes the work faster. Without stored notes, similar tasks in separate conversations would need their context explained again every time.